`UnwrapWebhookParams`, from `com.anthropic.core` in the Anthropic Java SDK, carries the inputs for verifying a Claude Managed Agents webhook with the beta method `client.beta().webhooks().unwrap`. Its builder takes the request body through `.body(...)` and a `com.anthropic.core.http.Headers` object through `.headers(...)`. The `Headers` object is filled with `putAll` from a `Map<String, List<String>>`.

```java
import com.anthropic.core.UnwrapWebhookParams;
import com.anthropic.core.http.Headers;

var webhookEvent = client.beta().webhooks().unwrap(UnwrapWebhookParams.builder()
    .body(rawBody) // as received
    .headers(Headers.builder().putAll(requestHeaders).build()) // Map<String, List<String>>
    .build());
```